Before her team adopts an automated company summary, Wanjiru, a market-data manager at a brokerage, wants to know which lookups it will make.

The Equity Research Tear Sheet, an analyst snapshot built by the tear-sheet skill in the S&P Global plugin (anthropics/financial-services on GitHub), follows a fixed starting query plan:

- Query 1: profile and market data
- Query 2: historical financials
- Query 2b: segments, if available
- Query 3: valuation and consensus
- Query 4: the most recent earnings call
- Query 5: stock performance, covering 1 month, 3 month, 6 month, 1 year and YTD returns
- Query 6: peer comps (comparable companies), only if the user provided them, repeated for each comp

Wanjiru cannot count on an exact total. Query 6 grows with the number of comps, and the skill tells Claude to break queries into narrower follow-ups when results are incomplete.